Dispatchers at a freight company report that this morning's update to their route-planning plugin broke a command. The developer's first idea is to dig out last week's archive and upload it again.

No re-upload is needed. In the Plugins API for Claude Enterprise organizations, `POST /v1/organizations/plugins/{plugin_id}` changes the served version, meaning the stored version that members receive. Passing an earlier version's ID as `served_version_id` rolls back. Once a fixed build has been stored without being served, passing that newer ID promotes it.

The change reaches members before the response returns, so dispatchers have the older build as soon as the call completes. The request creates no new version, and the response is the plugin object. It works on organization-owned plugins and requires an Enterprise Admin API key with the `write:plugins` scope.